`Tool.CacheControl` and `MessageCreateParams.CacheControl` are two of the places where the Claude C# SDK exposes prompt caching. The first sits on a tool definition, and the second sits at the top level of the request. A `TextBlockParam`, such as a block of the system prompt, has a `CacheControl` property too. Here the top-level one is set:

```csharp
new MessageCreateParams {
    Model = "claude-opus-5-6",
    MaxTokens = 4096,
    CacheControl = new CacheControlEphemeral(),
    Messages = [new UserMessageParam { Content = "Hello" }],
}
```